**My pull request for our MCP group's charter contains just the new `.mdx` file. Is that everything it needs?**

Two pieces are still missing. A pull request that submits a charter for a Model Context Protocol (MCP) working group or interest group has to add three things to the `modelcontextprotocol/modelcontextprotocol` repository:

1. The charter file itself, at `docs/community/working-groups/<name>.mdx` or `docs/community/interest-groups/<name>.mdx`.
2. A navigation entry in `docs/docs.json`, placed under Working Groups or Interest Groups.
3. A line under "Current groups".

Since you already have the first item, add the `docs/docs.json` entry under the heading for your type of group and the "Current groups" line to the same pull request.